**Approvals are processed in order, right? Call B can't run until call A is resolved, so the state I reviewed stays put.**

Neither assumption holds in a Claude Managed Agents session with async tools, where the agent keeps working while calls wait. A call that you allow can start while an earlier call is still waiting, so B may run before A.

The state isn't frozen either. A `user.tool_confirmation` covers the call's input and nothing more. It doesn't cover the files or the shell's working directory and variables, and other calls can change those during the wait. Approving `bash` with `sh release.sh` approves that command text. It doesn't approve the contents of `release.sh` or the directory that the shell is in when the command runs.